Late in an incident, Noah needs to stop his organization's Claude spans from reaching an overloaded collector. He has a terminal, an API key and no SDK installed.

A curl call to the Claude API's Update a Telemetry Destination endpoint does the job. A telemetry destination is the OTLP/HTTP endpoint that receives the spans, and its ID starts with `tdst_`. With that ID in `DESTINATION_ID` and his key in `ANTHROPIC_API_KEY`, he runs:

```bash
curl https://api.anthropic.com/v1/organizations/telemetry_destinations/$DESTINATION_ID \
    -H 'Content-Type: application/json' \
    -H 'anthropic-version: 2026-10-21' \
    -H "Authorization: Bearer $ANTHROPIC_API_KEY" \
    -d '{"state": {"type": "disabled"}}'
```

The same URL and three headers serve any update on `api.anthropic.com`, and only the JSON after `-d` varies. That body must contain at least one field to change, so an empty `{}` isn't enough. Spans produced while the destination is disabled aren't delivered later.